An agency maintains chat apps for several clients, and its lead developer, Fatima, wants one shared recovery routine for all of them. The routine keeps the text from an interrupted Claude Messages API stream, sends it in a second user message after the original question, and asks Claude to continue. It runs well in a new app on Claude Opus 5.5 (`claude-opus-5-5`).

Two limits decide where she can reuse it. The method works on Claude 4.6 and later models only, so a client app on an earlier model needs the approach described under error recovery in the Messages API streaming documentation. It also works for text only. A reply consists of content blocks, each holding one kind of content, and this routine resumes just the text.

Fatima lists each app's model first and enables the routine for text replies on Claude 4.6 and later.